A QA team has Claude click through staging builds of a mobile-game storefront. The browser runs in a container with its debugging port listening on `localhost`, and the team considers that port safe because the cloud firewall denies almost everything.

The firewall doesn't protect it. Network rules enforced outside the browser's container, such as a cloud firewall or a Kubernetes NetworkPolicy, don't see loopback (`localhost`, `127.0.0.1`) inside it. With only those rules, a page opened through the browser toolset (beta, Python and TypeScript SDKs) can reach anything listening on loopback. That includes a DevTools port, which shows a list of the browser's open tabs and the address that controls each one.

The URL policy doesn't close the gap either, because it checks only `navigate` URLs, and a clicked link or a redirect can lead to loopback. Don't rely on outside rules alone, and isolate the browser in a dedicated container or VM for each session.